Where does the reasoning go? A developer testing a Claude-powered warehouse stock checker has been logging the model's extended thinking as an extra chat message and appending the inventory lookup's result to the final answer.

Trace files in the `/claude-api build-eval` layout, which are the per-case conversations saved as `traces/<id>_rep<k>.json`, handle these pieces differently. A tool invocation becomes its own turn with `role` set to `tool_call`, the tool's `name`, and the pretty-printed arguments as `content`. What the tool returned follows as a `tool_result` turn. Thinking gets no turn of its own. It sits in the optional `thinking` field of whichever assistant or `tool_call` turn it preceded.

```json
[
  {"role": "user", "content": "Any M8 bolts left?"},
  {"role": "tool_call", "name": "check_stock",
   "content": "{\n  \"item\": \"M8 bolt\"\n}",
   "thinking": "Need the live count."},
  {"role": "tool_result", "content": "{\"count\": 340}"},
  {"role": "assistant", "content": "Yes, 340 are in stock."}
]
```